**Q: I'm new to the TRES schema and keep mixing up ids, keys and identifiers. When a gap is plugged, which field of the gap row goes where? And what about plain ETH?**

The `tres-recon-gaps` skill, from the TRES Finance plugin for Claude Code, fills the `createPlug` mutation (a one-time plug for a reconciliation gap) from the row's `asset` and `belongsTo` objects:

| Argument | Value |
|---|---|
| `platform` | `asset.platform` |
| `belongsToId` | `belongsTo.id` |
| `assetId` | `asset.key` |
| `assetIdentifier` | `asset.identifier` |
| `thirdPartyIdentifier` | `belongsTo.identifier` |

Although `assetId` is typed `ID!`, the value to pass is the asset key string. The value in `belongsTo.identifier` is the wallet address. For native assets such as ETH or AVAX, the skill sets `assetIdentifier` to `"native"`.